Aiko manages her machine setup as files and rebuilds her laptop from them regularly. She wants every terminal coding session to be reachable from her tablet, and she prefers a line in a config file over clicking through a menu after each rebuild.

Claude Code's Remote Control, which connects a local session to claude.ai/code and the Claude app, can auto-connect through a settings key as an alternative to `/config`. The key is `remoteControlAtStartup`. Aiko sets it to `true` in her user settings file, `~/.claude/settings.json`:

```json
{
  "remoteControlAtStartup": true
}
```

For terminal sessions, the effect of this key depends on where it is set. In user settings it turns auto-connect on, unless a settings source with higher precedence sets `false`.